Shell variables left in your terminal can end up driving your server's model calls when you bring self-hosted Claude Managed Agents back up on Docker Compose after a full disk, because Compose passes them through. Clear them with `unset ANTHROPIC_BASE_URL ANTHROPIC_API_KEY ANTHROPIC_AUTH_TOKEN`. Stacks with extra Compose files name all of them in `COMPOSE_FILE`, `docker-compose.yml` and any `docker-compose.override.yml` included, and a custom project name goes in `COMPOSE_PROJECT_NAME`. Then, in the Compose directory:

```bash
docker compose restart postgres
docker compose up -d
```